**How to fetch a local session transcript from the Compliance API**

1. Put the session's identifier in `LOCAL_SESSION_ID` and your key in `ANTHROPIC_COMPLIANCE_API_KEY`, then request the first page:

```bash
curl https://api.anthropic.com/v1/compliance/apps/sessions/local/$LOCAL_SESSION_ID/messages \
    -H 'anthropic-version: 2026-10-21' \
    -H "Authorization: Bearer $ANTHROPIC_COMPLIANCE_API_KEY"
```

2. Read the three top-level fields of the response: `data`, `next_page` and `session`.

3. Take the transcript from `data`. Each entry has type `compliance_local_session_message` and a `role` of either `user` or `assistant`. The default order is oldest first.

4. Use `session` for context. It is an object of type `compliance_local_session` describing the local session that the messages belong to, and a sample identifier begins with `clls_`. Its `user.email_address` is always null here, because the messages endpoint does not resolve email addresses.

5. Check `next_page`. A null value means that there is no further page. Otherwise it is a cursor prefixed `page_`, which goes into the `page` query parameter of the next request:

```bash
curl -G https://api.anthropic.com/v1/compliance/apps/sessions/local/$LOCAL_SESSION_ID/messages \
    --data-urlencode "page=$NEXT_PAGE" \
    -H 'anthropic-version: 2026-10-21' \
    -H "Authorization: Bearer $ANTHROPIC_COMPLIANCE_API_KEY"
```

6. Repeat until `next_page` is null. Pass the cursor back exactly as received and never parse it, since it is opaque and its format may change without notice.